**Q: I compacted, I restarted, and Claude Code is still using lots of memory. Someone mentioned a heap dump command, but it's not in my slash menu. Was it removed?**

It exists, but it's hidden from the command menu, so you have to type it in full:

```
/heapdump
```

This is the right tool at your stage: Claude Code's `/heapdump` is for finding what's holding memory when usage stays high after you compact and restart. It prints a memory summary in the conversation and writes two files, a JavaScript heap snapshot and a diagnostics file. Don't share the `.heapsnapshot` file or attach it to a public issue, because it includes names from your data, such as file names. With `--with-text` or before v2.1.359, it also holds your full conversation and credentials.